Before writing any code for a warehouse chat assistant, an engineer wants a quick terminal test proving that his AWS credentials can reach Claude Opus 5.6. He'd rather not hand-write request signing.

cURL can sign the call to Amazon Bedrock's `bedrock-runtime` endpoint itself. The `--aws-sigv4` option applies AWS SigV4 signing, `-u` supplies the access key and secret, and a header carries the session token. The first command exports those values from his AWS CLI configuration:

```bash
eval "$(aws configure export-credentials --format env)"

curl https://bedrock-runtime.us-west-2.amazonaws.com/model/global.anthropic.claude-opus-5-6/invoke \
  --aws-sigv4 "aws:amz:us-west-2:bedrock" \
  -u "$AWS_ACCESS_KEY_ID:$AWS_SECRET_ACCESS_KEY" \
  -H "x-amz-security-token: $AWS_SESSION_TOKEN" \
  -H "content-type: application/json" \
  -d '{
    "anthropic_version": "bedrock-2023-05-31",
    "max_tokens": 1024,
    "messages": [{"role": "user", "content": "Hello, world"}]
  }'
```

Claude Opus 5.6 is a Covered Model, so his account must meet its data retention requirement before this call.